A meal-kit company's developer is hunting for two separate SDK calls, one to give Claude tools in a single Slack channel and one for the entire workspace.

The Python SDK uses one method for both. The tools are a Claude Tag Bundle, a named set of access, and `targets.create()` takes its ID first, followed by a `target`:

```python
import anthropic

client = anthropic.Anthropic()
bundle_id = "capp_011CZkZjLP1cWxj5EtMmdgbq"

channel = {
    "type": "slack_channel",
    "slack_channel_id": "slch_011CZkZmRt4vNq8sHbYw2KdX",
}
workspace = {
    "type": "slack_workspace",
    "slack_workspace_id": "slws_011CZkZnWa7xPc3uJfZe5LgT",
}

target = client.beta.organization.claude_tag.bundles.targets.create(
    bundle_id,
    target=channel,  # or target=workspace
)

print(target.id)
```

The choice between them matters. A channel's members can use its Bundles through Claude, and a workspace attachment also reaches public channels, so a sensitive Bundle belongs only on private channels. The call needs an Enterprise Admin API key with `write:claude_tag`. The Claude Tag API is in beta and serves Claude Enterprise organizations only.